**At what stage of a project does Kate Hostetler's team at Miro bring in Claude Cowork?**

Increasingly at the start. Hostetler, Senior Product Marketing Manager at Miro, said in an Anthropic customer Q&A that Claude Cowork became a thought partner for "the messy, upstream part of the work," meaning figuring out how to approach an ambiguous project before anything exists to draft. By her account, that changed where the team reaches for it. They use it less as the last step in a process, for cleaning up and formatting, and more as the first step, "when you're still figuring out what you're trying to do."